Existing encrypted data depends on its CMEK config for decryption, and this limits what can change in the Claude API's external key configs. A config lives at the organization level, with workspaces attaching to it. A single workspace referencing it is enough to make the provider fields effectively immutable from then on. The organization-scoped config that behaves this way is the `ExternalKey` object.